**How long has the oldest item been sitting in my self-hosted Managed Agents queue?**

*I'd like to chart wait time for our self-hosted environment. Is there a timestamp for that, and what do I get when nothing is queued?*

Use `oldest_queued_at` from `GET /v1/environments/{environment_id}/work/stats` in Claude Managed Agents (beta). It holds the timestamp of the oldest item still in the queue, which includes both items waiting to be claimed and items claimed but not yet acknowledged. That timestamp shows how long the item has waited.

With no such item, the JSON value is `null`. SDKs represent that differently: `None` in Python and Rust, `nil` in Ruby, `Optional.empty()` in Java, and `""` in Go. The field is `oldestQueuedAt` in Java and PHP, and `OldestQueuedAt` in C# and Go.